Letting the model size its own thinking, with effort as the developer's guide, is how five Claude models work: Haiku 5.5, Sonnet 5.6, Opus 5.6, Fable 5.2 and Mythos 5.1. This approach is called adaptive thinking. The alternative on earlier Claude models is manual, controlled through `budget_tokens`, and goes by the name extended thinking. The two terms refer to separate modes and are not synonyms.